Claude Code cloud sessions, including Claude Code cloud scheduled tasks, run on cloud infrastructure instead of the user's machine, and the Compliance API session endpoints for Claude Enterprise do not return them. They are not remote sessions, even though both run in the cloud. The exception is a Claude Code cloud session that belongs to a project in the new projects experience, whose coverage is in beta. Remote session endpoints return sessions only from Cowork, Claude Tag, Claude Duet, and the new projects experience.